**Can I pick which model makes the auto mode safety decisions in Claude Code?**

Yes, provided the classifier runs on the client side. Auto mode is the permission mode in which a classifier checks Claude's tool calls, and Claude Code 2.1.302 added the `CLAUDE_CODE_AUTO_MODE_MODEL` environment variable to choose the model that the client-side classifier uses. The variable does not change the model for server-side auto mode.

The server-side classifier got a different improvement in 2.1.302. When a conversation grows too long for the safety check, Claude Code now compacts the conversation. Before that release, every checked tool call in such a conversation was denied.